**`MCPServer` and `FastMCP` with Claude file uploads**

`MCPServer` in `mcp` 2.3.0 and `FastMCP` in `fastmcp` 4.0.10 are Python server classes that don't pass along an upload request that a tool returns as a dictionary. An upload request is the `input_required` result that tells Claude where to send a user's file under the experimental extension `io.modelcontextprotocol/files`. Both classes convert that dictionary into an ordinary result, so Claude sends no file. A connector that receives uploads should use the low-level class:

```python
from mcp.server.lowlevel import Server
```